# Timeline: user-facing changes in Claude Code 2.1.235, 2.1.236 and 2.1.237

These three consecutive releases of Claude Code, Anthropic's agentic coding tool, are listed oldest first, with a selection of changes to what a user sees on screen.

**2.1.235**

- Spell checking reached the prompt input. The optional `spellcheck` setting underlines misspelled words during typing, and it uses the user's installed `aspell`, `hunspell` or `ispell`.
- Permission dialogs became more exact. What a dialog displays, and what its "don't ask again" options say, were made to always match what a grant would cover. If the contents cannot be shown in full, the dialog does not offer "don't ask again".

**2.1.236**

- The VS Code transcript gained screen reader support. It provides per-turn heading navigation and live announcements for four kinds of event: replies, permission requests, errors and status changes.
- The `/goal` command stopped waiting for the user in one situation. When a session is idle and its goal is parked behind long-running background work, the session checks in automatically after 30 minutes, then 1h, then 2h.
- The `/usage` command began showing the usage-credits spend row to Team and Enterprise members. A capped row appears at 0% before anything has been spent.

**2.1.237**

- A built-in output style named "Concise" appeared under Output style in `/config`. The changelog describes it this way: "Claude leads with results and skips preamble and narration, while doing the work just as thoroughly."